Sofia asked Claude to fix a crash in a Claude Code cloud session, then had it run the build in a folder on her connected laptop. The build still crashes, and the fix is nowhere in her local files.

There are two sets of files here. A cloud session has its own cloud copy of the repository, and the folder it uses on a connected computer is separate from that copy. Claude's fix went into the cloud copy, while the build used the files in the folder.

Sofia's folder is a clone of a GitHub repository that the session can push to, so she can bring it up to date with a message such as "Push your cloud changes and pull them into the folder on my laptop, then run the build again." That route depends on both conditions: a GitHub clone, and a session able to push to it.